A regulatory consultant's client makes a device that resembles an existing product but uses a different material, and the protocol has to address that comparison. For a device on the 510(k) pathway, Step 3 of the clinical-trial-protocol skill (anthropics/healthcare repository) has Section 6.1 name the predicate device or devices, meaning the ones the new device is compared against, with the manufacturer and the predicate's 510(k) number, called the K-number. The protocol then gives a substantial equivalence rationale on three grounds: similar intended use, with an explanation of how; similar technological characteristics (materials, design, energy source); and similar performance data. It also lists key differences from the predicate with a justification that they don't affect safety or effectiveness, which is where the client's new material belongs. The skill's README says its output is not regulatory advice.